**Worked Example: Measuring a Claude Science Pilot**

This illustration applies the pilot guidance in Anthropic's Claude Science adoption roadmap to a hypothetical bioinformatics group.

*The project.* The roadmap recommends work whose value is obvious in the first session. The group picks a single-cell dataset that would otherwise take three weeks. A CRISPR screen analysis or a literature synthesis before a program review would fit equally well.

*Before starting.* The group writes down its criteria upfront and schedules weekly check-ins. The analyses use real lab data.

*Metric 1, cycle time.* This is the most common measure. The group records how long the analysis took before Claude Science and how long it takes afterward, holding the dataset class the same.

*Metric 2, keep-rate.* For each result, the group notes whether the scientist or principal investigator trusts it without re-running it by hand.

*Metric 3, cold-reproduce rate.* The roadmap calls this reproducibility test specific to Claude Science. The group takes an artifact made in week one, gives its provenance bundle to a different scientist in week four, and confirms that this person can re-run it cold.

*A signal beyond the numbers.* Suppose a bioinformatician wraps the lab's internal normalization pipeline as a skill, so that every future session inherits it, and the group lead does the same for the API of the lab's LIMS (laboratory information management system). The roadmap treats champions, the people leading the pilot, saving their own skills as a strong sign of a working pilot. Such skills form the lab's catalog and can be shared across the organization.